How does a developer guide the replies of a support chatbot on the Claude API once the product facts are already in the prompt? The next step is to write out conversations that went well: a customer asks something, and the assistant answers the way the business would want. Anthropic sets the minimum at 4–5 such conversations, so a prompt with only one or two falls short of the recommendation. These conversations are called sample "good" interactions, and they are added after the static company and product text is written.